A developer at a media company is building an internal dashboard that shows, for each monitoring feed from the Claude API, which parts of the organization it applies to. She needs to know how many cases her display code must handle.

There are three. In the Claude API's beta Telemetry Destinations endpoints, each feed is a telemetry destination, meaning an OpenTelemetry destination registered for the organization. `BetaTelemetryDestinationWorkspaces` says which of the organization's workspaces a destination covers, and it is one of these variants:

- `BetaTelemetryDestinationWorkspacesAll`
- `BetaTelemetryDestinationWorkspacesInclude`
- `BetaTelemetryDestinationWorkspacesExclude`

Her code should branch on all three. For an `include` or `exclude` destination she needs a further request, because the workspace list isn't part of the destination object:

```
GET /v1/organizations/telemetry_destinations/{destination_id}/workspaces
```